**Claude Mythos on Google-managed Claude: three IDs and a preview**

Claude Mythos 5.2, 5.1 and 5 have limited availability on Claude Models on Google Cloud (Google managed), under the IDs `claude-mythos-5-2`, `claude-mythos-5-1` and `claude-mythos-5`. Claude Mythos Preview is a research preview that this offering provides to invited customers; Project Glasswing has more information. Claude Fable appears at the same version numbers, as `claude-fable-5-2`, `claude-fable-5-1` and `claude-fable-5` for Claude Fable 5.2, 5.1 and 5, without the limited-availability label.